What goes after the batch ID when there are no options to set? In Go code for Claude's Message Batches API, the answer is an empty struct literal, never nothing. Writing `Get(ctx, id)` leaves out a required argument. With the Anthropic Go SDK, a status check ends in `anthropic.MessageBatchGetParams{}`, and a request for results ends in `anthropic.MessageBatchResultsParams{}`.

```go
// Wrong:   client.Messages.Batches.ResultsStreaming(ctx, batch.ID)
// Correct:
stream := client.Messages.Batches.ResultsStreaming(ctx, batch.ID, anthropic.MessageBatchResultsParams{})
```